# Lecture notes: a Claude vision request, read from the outside in

Today's specimen is a Python request that asks Claude Opus 5.6 about a picture through the Messages API. We will peel it one layer at a time.

```python
import anthropic

message = anthropic.Anthropic().messages.create(
    model="claude-opus-5-6",
    max_tokens=1024,
    messages=[
        {
            "role": "user",
            "content": [
                {
                    "type": "image",
                    "source": {
                        "type": "url",
                        "url": "https://platform.claude.com/docs/images/vision-example.jpg",
                    },
                },
                {"type": "text", "text": "What is in the above image?"},
            ],
        }
    ],
)
```

**Layer one, the call.** The method is the same `messages.create` that handles plain text. Its three arguments are `model`, `max_tokens` and `messages`, and none of them is special to images. Whatever makes this a vision request sits deeper.

**Layer two, the message.** A single message with `"role": "user"` carries both the picture and the question. Its `content` is an array of content blocks, which are typed pieces of a message. The image block comes first, and the text block that asks "What is in the above image?" follows it.

**Layer three, the block.** The block declares what it is with `"type": "image"`.

**Layer four, the source.** A second `type` field lives inside `source`. Here its value is `"url"`, and it names the source type, not the kind of block.

**The return trip.** In Anthropic's sample response for this picture and question, `claude-opus-5-6` answers with one `text` block that describes a sunset illustration using Markdown bold labels and bullets. The `stop_reason` is `"end_turn"`, `stop_sequence` is `null`, and `usage` lists 1030 `input_tokens` and 350 `output_tokens`.